A music lesson marketplace has a custom tool for recurring bookings, and its arguments are awkward to explain in prose. The developer keeps a few known-good calls in a test file and wonders whether they can travel with the tool definition, and whether the web search tool could get samples as well.

For the booking tool, the Claude API has `input_examples`, a property that provides example input objects showing Claude how to call the tool. It works on user-defined tools and on Anthropic-schema client tools, where Anthropic defines the schema and the application executes the call.

Web search can't take it, since `input_examples` is not available on server tools, which run on Anthropic's infrastructure. Three client-side types are excluded too: `computer_toolset_20260801` and `browser_toolset_20260801` reject it with an `invalid_request_error`, and the wait tool returns a 400 error.